**The `tools` list with several strict definitions (Python SDK)**

The `tools` parameter of `client.messages.create` can hold several strict tools in one Claude API request, which suits a multistep agent. Every definition carries its own `"strict": True`, its own `input_schema` with a `required` list, and `"additionalProperties": False`. Inputs follow their schemas when the stop reason is `tool_use`. This example gives `claude-opus-5-6` a flight search and a hotel search.

```python
client = anthropic.Anthropic()

response = client.messages.create(
    model="claude-opus-5-6",
    max_tokens=1024,
    messages=[
        {
            "role": "user",
            "content": "Help me plan a trip from New York to Paris for 2 people, departing June 1, 2026",
        }
    ],
    tools=[
        {
            "name": "search_flights",
            "strict": True,
            "input_schema": {
                "type": "object",
                "properties": {
                    "origin": {"type": "string"},
                    "destination": {"type": "string"},
                    "departure_date": {"type": "string", "format": "date"},
                    "travelers": {"type": "integer", "enum": [1, 2, 3, 4, 5, 6]},
                },
                "required": ["origin", "destination", "departure_date"],
                "additionalProperties": False,
            },
        },
        {
            "name": "search_hotels",
            "strict": True,
            "input_schema": {
                "type": "object",
                "properties": {
                    "city": {"type": "string"},
                    "check_in": {"type": "string", "format": "date"},
                    "guests": {"type": "integer", "enum": [1, 2, 3, 4]},
                },
                "required": ["city", "check_in"],
                "additionalProperties": False,
            },
        },
    ],
)

print(response)
```